**Python example: telling a running agent the user's timezone**

*Need a snippet. Claude Managed Agents, Python SDK, session already exists. How do I inject the user's timezone as system context?*

Send a `system.message` event, which appends system-level context for this turn and every later turn:

```python
client.beta.sessions.events.send(
    session.id,
    events=[
        {
            "type": "system.message",
            "content": [
                {"type": "text", "text": "The user's current timezone is America/New_York."},
            ],
        },
    ],
)
```

The method lives under `client.beta`, takes the session ID first, and receives the event inside an `events` list. `content` is a list of text items. The agent's primary model has to support the event, as Claude Sonnet 5.5 and later do. A standalone send like this one is rejected while the session is idle with `stop_reason: requires_action`, waiting on tool events.